An AI assistant that needs to manage Firefox tabs, look at browsing history, search within a page or read a webpage's text can get that access over a local Model Context Protocol (MCP) connection. The server providing it is Firefox Control, a Claude marketplace plugin for Mozilla Firefox. Its listing names those four areas as what the MCP server opens up to assistants.